A finance controller asks the engineering team to put a spending ceiling on each session their agent runs. Her company has negotiated a discount, and she wants to know which price the ceiling counts against.

The setting belongs in the `budget` attribute of the `anthropic_beta_deployment` resource in the Anthropic Terraform provider. `budget` requires a `limit` attribute. Inside `limit`, the optional `max_list_cost` sets the maximum list cost that a session may accrue. List price is used regardless of any negotiated discount, which means the cap fires at or before the actual charge.

`max_list_cost` needs an `amount`, a string in cents, and a `currency`. Inside `budget`, a $25.00 cap looks like this:

```terraform
limit = {
  max_list_cost = {
    amount   = "2500"
    currency = "USD"
  }
}
```